**We prototyped tool toggling on Microsoft Foundry with `inline-tools-2026-09-15`. Will the same header carry over wherever we deploy Claude next?**

Not everywhere. Mid-conversation tool changes (the beta that adds and removes tools through `tool_addition` and `tool_removal` blocks) have two beta headers, and platform coverage differs.

Four platforms accept both `inline-tools-2026-09-15` and `mid-conversation-tool-changes-2026-07-01`: the Claude API, Claude Platform on AWS, Claude Models on Google Cloud (Anthropic managed) and Microsoft Foundry. On those, `inline-tools-2026-09-15` is the one to send, so your prototype is set up correctly.

Two platforms enable the feature only through `mid-conversation-tool-changes-2026-07-01`: Amazon Bedrock and Claude Models on Google Cloud (Google managed). A move to either of them means swapping the header. Claude Platform on AWS and Amazon Bedrock are separate platforms with different header support.